Before touching any code, the maintainer of a harbor berth-scheduling service wants a checklist for moving its Claude calls to API version `2026-10-21`. The service is written in Go, its build image has not been refreshed in a long time, and some of its packages import the SDK's cloud platform helpers.

Two items on that checklist are specific to the Anthropic Go SDK release for `2026-10-21`. The first is the toolchain: this release requires Go 1.25 or later, so the build image and developer machines need at least that version. The second is a pair of removed identifiers. `bedrock.DefaultVersion` and `vertex.DefaultVersion` no longer exist in this release, so the maintainer searches the repository for both names and removes every reference as part of the upgrade.